**Q: OK, I forked my session in Python. How do I actually keep talking in the copy? And I assume my old file checkpoints came along too?**

They didn't. A fork made with `fork_session()` in the Python Agent SDK (`claude-agent-sdk`) leaves out the original session's file checkpoints, the saved file states used for rewinding, so the fork cannot be rewound to any checkpoint captured before you forked.

Continuing is simple. The function returns a `ForkSessionResult`, and its `session_id` holds the UUID of the new session. Hand that to the `resume` option of `ClaudeAgentOptions`:

```python
from claude_agent_sdk import ClaudeAgentOptions, fork_session, list_sessions

sessions = list_sessions(directory="/path/to/project", limit=1)
if sessions:
    forked = fork_session(sessions[0].session_id, title="Try the OAuth approach")
    options = ClaudeAgentOptions(resume=forked.session_id)
```

Pass those options to `query()` or `ClaudeSDKClient` to carry on in the fork.